**Does handling a leaked MCP tunnel token in Claude Enterprise take one person or two? I'm setting up who gets paged.**

Page for two roles. The first is an Owner, meaning an Owner or Primary Owner, who works on the tunnel's page under **Organization settings > Tunnels** in claude.ai. That person revokes the leaked token, compares **Certificates** with the expected list, and checks each token.

The second is the engineer who runs the tunnel stack. The engineer lists the certificate authorities (CAs) that should be on the tunnel, hands the list to the Owner, and does every step that doesn't name the Owner. One step is shared: the Owner helps the engineer add any other CA that a proxy might still serve.